An in-house lawyer, a firm associate and a solo practitioner need different setup questions and different defaults in skills such as /matter-intake, /portfolio-status and /oc-status. One early question in Anthropic's litigation-legal plugin (repository anthropics/claude-for-legal) sorts them: "How do you work litigation?" Users choose among managing an in-house portfolio, producing work product at a firm, running a solo or small-firm caseload, and "Something else". That choice selects the interview's branches and the wording other skills use. The skill that asks it is `/cold-start-interview`.